`/bin/bash` must exist at that exact path on the host of every self-hosted worker for Claude Managed Agents (beta), whether it is the `ant` CLI worker or an SDK worker. The host has to run Linux or macOS. The worker's `bash` tool runs `/bin/bash` directly and does not consult `PATH`. On macOS, the binary at that path is the system Bash 3.2.